A security analyst studying the anthropics/claude-code repository has a question about its automated jobs. A workflow step lets Claude use a short list of tools. What happens if Claude tries something that needs permission and is not on that list?

The repository's CLAUDE.md answers this through auto permission mode. Every workflow step there that runs the Claude Code action passes `--permission-mode auto` in its `claude_args` input. According to CLAUDE.md, under that mode a tool call that needs permission and that the allowed tools do not cover runs only if Claude Code's safety review passes it. The call in the analyst's question is therefore neither run freely nor decided by the list alone: the safety review determines whether it goes ahead. CLAUDE.md pairs this with using `claude-opus-4-6` or a newer model, since on an older one Claude Code falls back to its default permission mode.